A game studio is setting up a coding agent on Claude Opus 4.8 to migrate an old build system. The job involves many tool calls and some delegation to subagents, which are helper agents that take on parts of the work. The engineer copied a small output limit from an earlier chatbot project and wonders whether it will do.

The agent runs at `xhigh` on the effort parameter, the setting that trades intelligence against token spend. At `xhigh` or `max`, Claude Opus 4.8 should be given a large max output token budget. The model needs that room to think and to act across its subagents and tool calls.

The recommended starting value is 64k tokens. The engineer should replace the chatbot's limit with that figure, run the migration task, and tune the budget from there.